**Q: Claude finished organizing and posted a summary. I assume that means I'm done and can close it out?**

Give it a quick check first. The summary from a Claude Desktop organizing task includes a "Cleaned up" list showing what was removed, so read it and confirm that everything on it was real junk. Then open a file or two in the new folders to make sure they landed where you would look for them. How carefully you check should depend on the stakes. Skimming is fine for screenshots, while something like a tax form or a contract deserves a closer look before you call the job finished.